**I have separate handlers for `user_profile_billing_not_authorized` and `user_profile_not_billable`, on the assumption that each code points to its own set of causes. Sound design?**

The assumption fails when a request has more than one thing wrong. In Claude Platform OAuth linked billing (beta), a request that fits causes of both `403` codes can get either one. Take a request sent with the wrong credential for a customer who also isn't linked: you can't predict which code the Claude API returns.

Handle the two codes together. Start with the causes for the code you received, and if none of them explains the refusal, go through the other code's causes as well.